Sleeping a fixed thirty seconds and then looking at every job is how a restaurant-menu platform's Python agent collects test results for Claude, so a short run sits unreported. Anthropic's async tool loop example for the Claude Messages API uses a helper, `take_finished(seconds)`, that blocks only until one running call finishes or the timeout passes:

```python
futures.wait(running.values(), timeout=seconds, return_when=futures.FIRST_COMPLETED)
results = []
for tool_use_id, future in list(running.items()):
    if not future.done():
        continue
    del running[tool_use_id]
    package = packages.pop(tool_use_id)
    # append a tool_result for this call
```

`running` maps each `tool_use_id` to the future of its background job, and `packages` maps the same ID to a package name. After the wait, the helper returns a `tool_result` for every future that is done, which can be more than one, and drops those from both dicts. Unfinished calls stay tracked and keep running.